`rtms.onWebhookEvent` is the entry point of the minimal `@zoom/rtms` app shown in the partner-built Zoom plugin's SDK Quickstart. The SDK starts the webhook server for it automatically. The handler returns unless the event is an RTMS start event; otherwise it creates a client, registers callbacks such as `onTranscriptData` and calls `client.join(payload)`. All WebSocket complexity is handled by the SDK.

```javascript
import rtms from "@zoom/rtms";

const RTMS_EVENTS = ["meeting.rtms_started", "webinar.rtms_started", "session.rtms_started"];

rtms.onWebhookEvent(({ event, payload }) => {
  if (!RTMS_EVENTS.includes(event)) return;

  const client = new rtms.Client();

  client.onTranscriptData((data, timestamp, metadata) => {
    const text = data.toString('utf8');
    console.log(`${metadata.userName}: ${text}`);
  });

  client.join(payload);
});
```